Sprint and board endpoints in the Canopy build plan (the JIRA-like app specification in the archived repository anthropics/riv2025-long-horizon-coding-agent-demo) total five entries in `shared/src/endpoints.ts`. Three cover sprints: `createSprint`, `listSprints` and `updateSprint`. Two cover boards: `getBoard` and `updateBoard`, the second taking an `UpdateBoardSchema` body. Creation, listing and board retrieval are nested under the project's path.

```typescript
createSprint: { method: 'POST', path: '/projects/:id/sprints', body: CreateSprintSchema, response: SprintSchema },
listSprints: { method: 'GET', path: '/projects/:id/sprints', response: z.array(SprintSchema) },
updateSprint: { method: 'PUT', path: '/sprints/:id', body: UpdateSprintSchema, response: SprintSchema },
getBoard: { method: 'GET', path: '/projects/:id/board', response: BoardSchema },
updateBoard: { method: 'PUT', path: '/boards/:id', body: UpdateBoardSchema, response: BoardSchema },
```